Getting from an idea to a design that is ready to export or share takes setup, description and iteration. The user begins a design, brings in a design system and supplies context like screenshots or a codebase. Next comes a description of what to build, which Claude turns into a working design on a canvas beside the chat. The user reviews it and keeps refining with chat messages, inline comments or edits made on the canvas. This pairing of conversation and canvas is how Claude Design works.